**Which domain restrictions apply to a subagent's web tools in a Managed Agents multiagent session? Just the ones I defined on that subagent?**

Its own lists are only one of three sources. In a Claude Managed Agents (beta) multiagent session, where several agents are coordinated within one session, all domain lists relevant to a thread are enforced simultaneously. For an agent that appears in the `predefined_agents` list of `subagents`, these per-tool lists bind `web_search` and `web_fetch`:

* the `allowed_domains` (the only reachable hosts) and `blocked_domains` (unreachable hosts) that the agent sets itself
* the lists of any agent that called it
* the current lists of the agent that the session runs

When a subagent can't reach a host you expected, check all three.